**When an MCP client can believe what a tool says about its behavior**

A Model Context Protocol server can describe the behavior of its tools, but a client may not take those descriptions at face value from just any server. MCP version 2026-07-28 makes this mandatory on trust & safety and security grounds: unless the server providing them is trusted, the client MUST treat them as untrusted. Servers are not required to supply these behavioral properties at all. When they do, the properties appear in the tool definition's `annotations` field.